Skipping a browser action does not mean leaving it unanswered. In a hand-written loop that uses the Anthropic TypeScript SDK's beta browser toolset without the tool runner, a failure or refusal stops the turn's remaining browser actions, yet each of those `tool_use` blocks still needs a reply. The loop writes that reply itself instead of calling `browser.toolResult()`, as a `tool_result` marked `is_error: true`, with the ID and toolset name taken from the skipped block.

```ts
{ type: 'tool_result', tool_use_id, toolset_name, is_error: true,
  content: 'Not executed: an earlier action in this turn failed.' }
```